A consultant serves clients on three clouds, and her shell profile has collected credentials for all of them. Today a command went somewhere that she didn't intend.

The `ant` CLI, the official Claude Platform command-line tool, ranks these credentials in a fixed order, highest first:

1. An API key (`ANTHROPIC_API_KEY`), an auth token or a profile named with `--profile`
2. Settings for Claude Models on Google Cloud (Anthropic managed)
3. Settings for Claude Platform on AWS
4. Settings for Claude in Microsoft Foundry

A leftover `ANTHROPIC_API_KEY` therefore beats all three cloud setups, and Google Cloud settings beat her AWS ones. To see which is in use, she runs:

```sh
ant auth status
```

To reach Foundry, she must first clear whatever ranks above it.